A valuation reviewer has a cost for shareholders' money, a cost for borrowed money and the mix of the two. He needs one rate for discounting and a worked case to test his spreadsheet against.

That rate is the weighted average cost of capital (WACC). Task 3 (Valuation Analysis) of the initiating-coverage skill, in Anthropic's anthropics/financial-services repository, gives the formula, where E is equity, D is debt and V is their sum, followed by an illustrative example:

```
WACC = (E/V × Cost of Equity) + (D/V × Cost of Debt × (1 - Tax Rate))

WACC = (90.9% × 11.35%) + (9.1% × 6.5% × (1 - 25%))
WACC = 10.32% + 0.44% = 10.76%
```

The example has 90.9% equity at an 11.35% cost, 9.1% debt at 6.5% pre-tax and a 25% tax rate. The 10.76% result is rounded to 10.8% for the base case.